# An M&A deal in sequence with the Corporate Counsel Plugin

The M&A module of the Corporate Counsel Plugin (`corporate-legal`, in Anthropic's claude-for-legal repository) has tools for the stages of a deal from setup through integration.

**Deal opening.** Per-deal setup runs through `/corporate-legal:cold-start-interview --new-deal`, a flag that applies to the M&A module alone. The interview command also takes `--module [m&a | board | public | entities]`.

**Diligence.** `/corporate-legal:diligence-issue-extraction [folder]` reads documents from the virtual data room (VDR) and extracts issues by category in the house format. For teams that use Luminance or Kira, the ai-tool-handoff skill integrates with those tools, pairing bulk extraction with a QA layer.

**Reporting to the team.** The deal-team-summary skill writes briefs in three tiers, addressed to the exec level, the deal lead and the working team.

**Disclosure schedule.** Diligence findings become a material contracts disclosure schedule through `/corporate-legal:material-contract-schedule`, which follows the definition in the purchase agreement.

**Approach to closing.** `/corporate-legal:closing-checklist` shows what is blocking the closing and lays out the critical path. The checklist is self-updating: it ingests results from diligence and from schedule builds.

**After closing.** `/corporate-legal:integration-management` handles the post-closing period with a workplan phased at Day 1, 30, 90 and 180. It keeps a Required Consents tracker tied to purchase agreement deadlines, handles contract assignment at scale from either a repository or a manual list, and produces weekly status reports.